Cars queue up whenever a drive-through ordering assistant hesitates, and since its move from Claude Haiku 4.5 to Claude Sonnet 5.6 (`claude-sonnet-5-6`) the developer has been hunting for speed. Claude Sonnet 5.6 can't turn thinking off, and thinking takes time. There are three options for the Messages API code, to be tried in order.

First, use `low` effort, in Python `output_config={"effort": "low"}`.

Second, if responses are still too slow, prompt the model to think less. This can lower quality, especially on tasks that need reasoning, so complicated orders deserve a test.

Third, and only if neither is fast enough, use Claude Sonnet 5.5 (`claude-sonnet-5-5`) with thinking off. That model turns it off with `thinking={"type": "between_tools"}` instead of `"disabled"`. For an app already on Claude Sonnet 5.5, this last option means staying there.